Persistent storage and MCP are two capabilities that Anthropic announced together on October 21, 2025 for the apps, tools and games people build through conversation with Claude. The news came as a dated update to an earlier post from June 25, 2025. The feature that gained support for both is artifacts, available in the Claude app.